The support chat at an online bike shop shows Claude's answers live, and its Rails developer also wants to save each finished reply as one record. So far he has been collecting fragments in an array and stitching a message together by hand.

`MessageStream#accumulated_message` in the Anthropic Ruby SDK does that assembly. A `MessageStream` is what `client.messages.stream` returns. The method blocks until the stream has been read to completion and returns the accumulated `Message` object. It can also be called after the entire stream has been iterated with `stream.each`, so live display and storage share one request.

```ruby
stream.each do |event|
  case event
  when Anthropic::Streaming::TextEvent
    print(event.text)
  end
end

accumulated = stream.accumulated_message
puts("accumulated message: #{accumulated.to_json}")
```

The JSON from `accumulated.to_json` is what he writes to his database.